Before any escalation brief is written, Claude is told to confirm that the issue warrants escalation at all, using criteria titled "When to Escalate vs. Handle in Support". That check follows five questions: What is broken or needed? Does it affect specific customers, a segment, or all users? How long has it gone on? What has been tried? Why escalate now? Together these make up step one of the customer-escalation skill in Anthropic's customer-support plugin.